The primary owner and organization owner roles are the two roles that can create an Enterprise Admin API key in a Claude Enterprise organization. Their reach differs. A primary owner may select any scope for the key. An organization owner is restricted twice: the selectable scopes are Compliance API scopes only, and the key must be for that owner's own organization.